**Is a one-line summary of each conversation enough for the traces folder, or does the eval report want everything?**

It wants everything. In an eval built with `/claude-api build-eval`, each case and repetition gets a file named `traces/<id>_rep<k>.json` that holds the full conversation as a JSON list. Every item is a turn shaped `{role, content, thinking?, name?, attachments?}`, where the last three keys are optional. `role` takes one of five values: `system`, `user`, `assistant`, `tool_call` or `tool_result`. A case with no tools can be as small as this:

```json
[
  {"role": "system", "content": "You answer geography questions."},
  {"role": "user", "content": "What is the capital of Peru?"},
  {"role": "assistant", "content": "Lima."}
]
```

Without the trace file, the report has no click-through for that case and you can't audit its behaviour.